A bookkeeper on a Pro plan opens the Claude Desktop app, sees a notice that she has been moved to the cloud, and searches her settings for the switch that kept tasks on her own machine. The switch is gone. On October 6, 2026, new Claude Cowork tasks on Pro, Max, and Ultra plans began running in the cloud, meaning on Anthropic's servers, on every surface. The "Only on your computer" option in Settings > General was removed, which left no setting on those plans to choose where a task runs.

Users still set to run Cowork only on their computer were moved the next time they opened the desktop app and were shown a notice. There was nothing to set up and no way to switch back. For new tasks that run only on her computer, she can use Claude Code in the desktop app.